Curators at a small museum hand over object photos and a PDF catalog. From those, an exhibit-planning tool must produce wall labels in Word, a slide deck for the board and an inventory in Excel. Its developer expected to chain several conversion services together.

The Claude API's code execution tool, which lets Claude run Python in a sandboxed container, already carries file-processing libraries: openpyxl, xlsxwriter, pillow, pypdf, pdfplumber, python-docx and python-pptx are all pre-installed. Claude can read the catalog with pypdf or pdfplumber, crop photos with pillow, write labels with python-docx, build slides with python-pptx, and create the inventory with openpyxl or xlsxwriter.

A library outside the pre-installed set cannot be added at runtime, since the container has no internet access. When saving generated files to disk, the tool should sanitize each filename with `os.path.basename()` to prevent path traversal and write to a dedicated output directory.